**Troubleshooting: An Agent's Context Is Large and the Cause Is Unclear**

*Applies to agents on the Claude API, using techniques from the Claude Cookbook's Python notebook "Cost Optimization on the Claude API."*

**Symptom:** Token counts are high, and it is not obvious whether the weight was there from the start or built up over turns.

**Check 1: Weigh the prefix.** The prefix is the system prompt plus the tool schema, the fixed content present before the first user turn. The notebook measures it with `count_tokens`. Its example agent, an insurance claims adjuster, starts heavy: besides a persona and a response shape, the system prompt carries a full underwriting manual of about 12K tokens from `assets/policy_manual.md`.

**Check 2: Watch each turn.** The notebook defines this helper to draw per-turn context size:

```python
def context_bar(label, seen, prev=None, cache_w=None, cache_r=None, *, full=180_000, width=44):
    solid = min(width, round(seen / full * width))
    bar = "█" * solid
    delta = f" ({seen - prev:+,})" if prev is not None else ""
    cache = f"{cache_w:>10,} {cache_r:>10,} " if cache_w is not None else ""
    print(f"{label:<32s} {bar:<{width}s} {cache}{seen:>8,}{delta}", flush=True)
```

The solid bar stands for the tokens that the model saw. With the defaults, 90,000 tokens fill 22 of the 44 characters, and the bar stops growing at `width`. Passing `prev` adds the turn-over-turn delta. Passing `cache_w` and `cache_r` logs how much of the turn was a cache write and how much was a cache read.

**Reading the results:** A large `count_tokens` figure places the weight in the prefix. Positive deltas turn after turn show multi-turn context compounding, which the guide treats under agent-loop efficiency.